# Cleanup habits that break a fallback credit retry

Retry code often tidies a request before resending it to another model. With Claude Platform's fallback credit (beta), where a retry redeems the token from a refused request, some tidying is harmful, some is required and some is irrelevant.

**Harmful: stripping blocks from earlier turns.** Leave `thinking`, `redacted_thinking` and `connector_text` blocks where they are. The API handles them, and `messages` has to match the refused request.

**Harmful: rebuilding settings for the new model.** Besides `messages`, the fields that must match are `system`, `tools`, `tool_choice`, `thinking`, `cache_control`, `output_config`, `mcp_servers`, `context_management` and `container`, with narrow exceptions for effort, `thinking` and `output_config.task_budget`.

**Required: removing `fallbacks`.** Copying the whole request carries it over by accident. Check `speed: "fast"` at the same time. It may stay only if the fallback model has fast mode, it may be dropped, and it may not be introduced on the retry.

**Required: trimming the refused `content` when continuing.** If the token can continue the response, `content` contains only model output, with the explanation in `stop_details.explanation`. Apply these steps in sequence:

1. Omit client `tool_use` blocks that have no `tool_result`.
2. Omit a `fallback` block from an earlier server-side fallback, unless you send a `server-side-fallback` beta, which the block needs.
3. Remove trailing whitespace when the final block is `text`.

**Irrelevant: preserving bytes.** The API compares parsed requests, so reformatted JSON still matches.

**Free to change:** `model`, `max_tokens`, `stop_sequences`, `stream`, `metadata` and `service_tier`.